**Q: My understanding is that the tier groups in a `k12-lesson-differentiation` social studies plan aren't meant to be fixed. Correct? And what's the Anchor Activity section for?**

Correct. The Flexible Grouping section of the teacher plan in Anthropic's skill must state explicitly that groups are revisable after the formative check. It also gives the current tier assignments and the evidence or basis for placement, such as a prior sourcing task or exit ticket, or "Default profile applied — no diagnostic data available".

The Anchor Activity section repeats the student-facing task printed on every worksheet, pulled in with `from_shared: anchor_activity`. It adds one teacher-only line that says when to deploy the task and why it requires disciplinary reasoning.